A chat bot at a parking-payment startup is supposed to cheer whenever a teammate opens a pull request with Claude Code. Its author polls the organization's usage endpoint once a minute and compares `pull_requests_by_claude_code` with the previous value. The cheers arrive long after everyone has moved on.

Faster polling will not fix this, because the Claude Code Analytics API is not a real-time source. It provides daily aggregated metrics only, so each record holds counts for a day rather than individual events. Activity typically appears within 1 hour after the user completes it, and responses contain only data older than 1 hour.

The API works well for a once-a-day summary, requested with an Admin API credential and the UTC day in `starting_at`:

```
https://api.anthropic.com/v1/organizations/usage_report/claude_code?starting_at=2025-09-08
```

For real-time monitoring, consider Claude Code's OpenTelemetry integration instead.